Before her team spends time on a new security tool, Elena, an application security engineer, wants two answers. Does it check whether a reported flaw is genuine, and does it follow the flaw after reporting it?

The description of the Cyber 101 virtual workshop from Anthropic and its partner Tenex speaks to both questions for Claude Security. According to that description, Claude Security finds a vulnerability, checks that it is real, and tracks it until it is fixed. The check answers Elena's first question and the tracking answers her second. The workshop shows this in a part called "How Claude Security works," which also includes a demo of the Claude Security plugin. Elena can watch that part of the 90-minute session to see the three steps and the plugin before she decides.